**Q: I want Claude to answer questions about my users' GitHub accounts. I figured I'd skip MCP and write a few tools myself. How bad could it be?**

It grows quickly, because GitHub has a huge amount of functionality: repositories, pull requests, issues, projects and much more. Without Model Context Protocol (MCP), covering those features means creating a very large number of tool schemas and functions on your own server, with one pair for `get_repos`, another for `search_issues`, and so on. You have to write all of that integration code, test it, and then keep maintaining it, so the cost continues after launch. MCP lets you connect to an MCP Server for GitHub where the tools are already implemented.